**Omitted fields are preserved on a Claude Managed Agents update, so `inference_geo` stays put if I resend `model` without it, right?**

That rule does not extend to the contents of a `model` object you supply. `inference_geo` pins the geography serving the agent's model requests (`"us"` or `"global"`) and is nested inside `model`. Every `model` field other than `effort` is replaced along with the object, so sending `model` without `inference_geo` clears the pin. Requests then follow the workspace's default inference geo. To keep the pin, repeat it in the `POST /v1/agents/{id}` body:

```json
{"model": {"id": "claude-opus-5-6", "inference_geo": "us"}}
```

Leaving `model` out of the update entirely also preserves the pin.